Deletion is kept apart from other S3 work on the review role that the Enterprise Frontier Safeguards (EFS) CloudFormation template creates for a Claude Platform customer's bucket. Sessions whose STS source identity is `anthropic-efs-review-cases` or `anthropic-efs-review-responses` cannot delete, and either one gets all of the role's non-removal grants. Permanently removing object versions under `review-cases/`, `review-summaries/` or `review-notices/` takes a session whose only S3 abilities are listing versions and deleting there. That session carries the source identity `anthropic-efs-review-removal`.